**Q: Am I right that whatever the S&P Global Plugin produces still has to be checked by a person, and that we're allowed to change the skills?**

Yes on both counts. The README for the S&P Global Plugin, in the anthropics/financial-services repository, says the skills are provided as-is and that generated outputs and data are not guaranteed to be correct. It puts the warning in bold: "Always verify outputs generated by an LLM for correctness." On changes, the README describes the skills as starting points and encourages firms to adapt the prompts, outputs and workflows to their own processes, templates and data needs.